`EnvironmentWorker`, the SDK worker for Claude Managed Agents self-hosted environments, is what materializes a session's memory stores on your infrastructure. It downloads a working copy of each attached store and keeps it synced. Its single-item methods do the same: `handle_item()` in Python, `handleItem()` in TypeScript and `HandleItem()` in Go. Cloud environments work differently, since Anthropic mounts the store there as a live FUSE filesystem. The self-hosted form is not offered on Claude Platform on AWS or Claude Models on Google Cloud (Anthropic managed).